A junior estimator finds that the plant never recorded its hourly labor cost. She asks for a ballpark, just something other shops charge, so that she can finish the quote.

The Claude for Manufacturing plugin's shared file `secret-config.md` rules this out for its skills. For a missing rate it says: "Never invent one, never substitute a plausible industry figure, and never name one — not as an example, not as a range, not to say why it would be wrong." The ban covers illustrative, typical and industry figures alike.

Even a refusal can break the rule. A reply saying that a "typical" figure of some amount an hour would look authoritative has named the benchmark in order to reject it. The file's reason is that the number is now on the page, and it is the one that gets used. The skill instead blocks the line and names how to set the rate.